**Checklist before federating an AWS workload with the Claude API**

*New to this. What do I need in place before I start setting up workload identity for Claude on AWS?*

Setting up Workload Identity Federation (WIF) between AWS and the Claude API has three practical prerequisites:

- An AWS workload with an IAM role attached. An EKS pod, ECS task, Lambda function, or EC2 instance qualifies.
- Either the `aws` CLI or an AWS SDK, available inside that workload.
- Permission in the Claude Console, for your Anthropic organization, to create service accounts, federation issuers, and federation rules.

It also helps to know those three Anthropic resources beforehand. The federation issuer registers who signs the tokens, and the federation rule matches incoming tokens and points them to a service account.